A hackathon participant building a weather bot for Zoom Team Chat enters her server's address in Zoom Marketplace and saves it, but Zoom's check of the address fails. Her server is running and receives the request, so she wonders what Zoom wanted in return.

When the Bot Endpoint URL is saved, Zoom sends a validation request, the `endpoint.url_validation` event, which fires when the URL is configured or changed. The Team Chat webhook guide in the Zoom plugin for Claude lists "URL validation fails" among its common webhook issues and gives the cause as an incorrect response format. The solution is for the endpoint to return plainToken and encryptedToken. She changes her handler for that event so that its response contains both values. The guide counts Zoom's successful validation of the endpoint URL as one sign that the webhook is working.